**How does skill scanning handle big skills and plugins? One of ours has several hundred KB of text.**

Claude Desktop on third-party (3P) routes large content to a different model. During skill scanning, the check for malicious skills and uploaded plugins, one of the models that allow larger skills runs the scan in either of these cases: a skill has a text file over 100 KB, or a skill or plugin has over 400 KB of text in total. In Claude Desktop 20.12914.0 or later, if your organization's model list has no such model, the usual model scans a plugin in parts. A skill over those sizes isn't saved when the list lacks a model that allows larger skills.